Before sharing a folder of old launch reviews, a general counsel at an education company asks what Claude will take from them, especially since his team has never used a formal checklist.

The cold-start-interview skill of the product-legal plugin, in Anthropic's claude-for-legal repository, tells Claude to extract four things from these seed documents. One is the categories used: whether the team works from a formal framework or freestyle, Claude notes what it actually checks. Another is risk calibration, meaning what was raised, blocked or waved through for each launch, built into a table. A third is the output format, whether memo, ticket comment or checklist, along with length, tone and structure. The last is common patterns, because the same issue appearing across multiple launches is a systemic thing to note. His team's freestyle reviews are therefore usable as they are.